**Does the invoice have to be converted to JSON first?**

*I assumed that to get structured data out of Claude, I'd have to feed structured data in, along with a long prompt listing every field. True?*

Neither is needed in the invoice example for structured outputs in the Anthropic Python SDK. The input there is plain text, with lines such as `Invoice #12345`, `Customer: Acme Corp`, `2 widgets at $150.00 each` and `Total: $500.00`. It goes into a single user message behind one short instruction:

```python
messages=[
    {"role": "user", "content": f"Extract invoice data from: {invoice_text}"}
]
```

Field names and types live elsewhere. They are declared in a Pydantic model, such as an `Invoice` class with `customer_name: str` and `total_amount: float`, which is passed to `client.messages.parse()` as `output_format`. Claude's response follows that schema.